A long flat list of Model Context Protocol (MCP) primitives can confuse an LLM once it sits in the context, so the model may select poorly. The same list uses up many tokens, raising both processing cost and response latency. Developers, lacking organizational tools, find the primitives harder to manage and maintain. Named context overload, inefficient operations and poor developer experience, these are the three in-scope problems of the MCP Progressive Disclosure Working Group.